# Summary versus provision trace in the amendment-history skill

Anthropic's claude-for-legal repository includes a commercial-legal plugin whose amendment-history skill produces one of two reports. Mode 1 is a summary of all changes to a contract. Mode 2 is a provision trace, which follows a single clause through its versions.

| | Mode 1: summary | Mode 2: provision trace |
|---|---|---|
| Opening | Base agreement date, number and date range of amendments, last-amended date | Exact quote of the original language with a one-sentence plain-English gloss |
| Amendments covered | One entry per amendment, under "What changed — chronological" | Only amendments that touched the provision; the rest are skipped entirely |
| Present state | A "Net current state" table | "Current controlling language", with its section, document and date |
| Flags | "Watch items" | "Watch items" |

For each amendment that it includes, a provision trace gives exact "Was" and "Now" quotations and one sentence on the practical effect for the parties.

Both reports carry watch items, but the two lists point Claude at different problems. In Mode 1 the concern is inconsistency across the whole set of documents: an amendment that modifies a provision already deleted, contradictory language between amendments, a party name that changed without a formal assignment, or a section number that shifted from one document to another. Each of these flags must carry section references.

Mode 2 narrows the checks to the clause being traced. The common questions are whether the provision is subject to the liability cap or carved out of it, whether its section number moved across amendments, and whether the amendment language conflicts with another provision. A shifted section number is the item that appears on both lists.